An explicit `600000` in `CLAUDE_CODE_PRINT_BG_WAIT_CEILING_MS` equals Claude Code's default 10-minute background-work cap, yet setting it still matters in one case. With `--input-format text`, the default, a non-interactive `claude -p` run stays open for every wakeup that Claude schedules until the loop is over, regardless of the ten minutes, and other background work can keep going in the meantime. Setting the variable yourself caps that other work while the run has a pending self-paced `/loop` wakeup.